Imagine a Python tool that writes Claude's streamed release notes into a file as the text arrives, and the stream is interrupted midway. The file may now hold only the first part of the notes. Any interrupted Claude API stream can leave an application with incomplete content like this, so the tool needs a path for that case, separate from normal completion. The best practice that covers it is to handle partial responses.